**Matching your tool's output to the agent's request**

Your system executes custom tools for a Claude Managed Agents (beta) session, so the output has to point back at the request. That request is an `agent.custom_tool_use` event with the name, input and `evaluated_permission`; run the tool only if the call is allowed. Reply with a `user.custom_tool_result` holding the result content plus the request's event ID. The ID goes in `custom_tool_use_id` (`CustomToolUseID` in Go and C#, `customToolUseID` in PHP, `customToolUseId` in Java). A Python payload, where `output` is your tool's text:

```python
{
    "type": "user.custom_tool_result",
    "custom_tool_use_id": event.id,
    "content": [{"type": "text", "text": output}],
}
```